**If an asset-comps run gets interrupted, where is its progress kept?**

The asset-comps skill, in Anthropic's anthropics/life-sciences GitHub repository, stores its resumable state in what it calls waypoint files. All of them live in `<workdir>/waypoints/`, a folder inside the run's working directory. The skill gives Claude two instructions about these files: read them on startup, and write them after each phase. The writes record where the work stands once a phase ends, and the startup read loads that saved state back in. The files in that folder are `progress.json`, `enumeration.json`, `findings.json` and `competitive_map.md`.